End-user consent should come before the computer use tool is enabled in a product built on Claude Platform. The tool gives Claude screenshot capture plus mouse and keyboard control, and it carries risks distinct from standard API features, heightened on the internet. Developers have two steps to complete first: inform end users of the relevant risks, and obtain their consent.